**`aud` as a one-item array in Managed Agents grants**

`aud` is the audience claim of a workload authorization grant, the JWT that Claude Managed Agents presents to an authorization server in this beta feature. Its value is an array containing only your server's issuer, meaning the URL that identifies your authorization server, written exactly as your metadata has it:

```json
{
  "aud": ["https://auth.example.com"]
}
```

This differs from `iss`, which holds the customer's Anthropic issuer URL.